Requested tracking changes in Google Tag Manager (GTM) can be planned and implemented through a Claude marketplace plugin, with the work placed in an explicit unpublished GTM workspace. The approach relies on native entity tools and existing configuration, plus dependency-aware validation and read-back. HireOtto Marketing Skills provides this through its gtm-tracking-implementation skill.